**Telling Anthropic's roles from ours: is an if/else enough?**

My plan for roles from the Claude API is: if built-in, label it as Anthropic's, else label it custom. Which field do I test?

**Answer:** Test `source.type`, but drop the catch-all else. Each role from List RBAC Roles (`GET /v1/organizations/rbac_roles`, beta organization API, Claude Enterprise organizations only) has a `source` object whose `type` says whether the role is `built_in` or `custom`. More values may be added, so a role that isn't `built_in` shouldn't be assumed to be `custom`. In Python, with `role` as one parsed item from `data`:

```python
kind = role["source"]["type"]
if kind == "built_in":
    label = "built-in"
elif kind == "custom":
    label = "custom"
else:
    label = "other"
```